AskUserQuestion, a tool that presents a choice picker, has a limited role in the `/claude-for-msft-365-install:setup` command for the Claude Office add-in. The command tells Claude to use it only at actual branch points, such as gateway vs Vertex or per-user vs org-wide. It is not to be used for capturing IDs, URLs or secrets that the admin pastes back from a console, because the admin is holding a string rather than choosing among options. For those values Claude says something like "paste the Client ID when you have it" and reads the reply.